The `--web` flag is an option of `ant beta:sessions connect`, the ant CLI command added in version 1.32.0 that follows a Claude Managed Agents session live. Passing the flag opens the Console's session viewer, which is served locally. Anthropic described it in its changelog on September 10, 2026.

```
ant beta:sessions connect --web
```